With web search and fetch, Claude Managed Agents (beta) gives Claude two related abilities: searching the web and retrieving the content found at a URL. Both come built in. A domain restriction is optional and takes one of two forms. An allowlist names the domains that the agent may reach, and a blocklist names the domains that it must avoid. A developer who does not need either list can leave the restriction off.